**Q: How do you spot that an RFQ is a revision and not a new job? Asking about the Claude for Manufacturing intake skill.**

The customer-inquiry-intake skill in the Claude for Manufacturing plugin names three signals worth checking on an incoming request for quotation (RFQ):

- The customer's own reference appears again.
- The same part and the same customer turn up within a short window.
- A filename or subject line contains "revised," "updated," or "rev 2".

When the request is a revision of an earlier one, the skill tells Claude to link it by setting `supersedes_rfq` instead of creating a duplicate. Otherwise the plant may quote the same job twice against different requirements and send both quotes.